A test engineer, Yuki, is writing unit tests for the code that lets Claude read and patch files in her company's build scripts. She needs realistic fake inputs for "show me this file" and "swap this text for that text", and has been guessing at field names such as `filename` and `replacement`.

Those guesses don't match what Claude's Text Editor Tool sends. Each request has a `command` field. The `view` command's input carries a `path`. The `str_replace` command's input carries `path`, `old_str` (the text to replace) and `new_str` (the text that takes its place). Her Python fixtures can look like this:

```python
view_input = {"command": "view", "path": "./main.py"}

replace_input = {
    "command": "str_replace",
    "path": "./main.py",
    "old_str": "hi there",
    "new_str": "hello",
}
```

With `text_editor_20250728`, for Claude 4 and later models, she pairs these with the tool name `str_replace_based_edit_tool`.